**Failover while an upstream is down**

Failover in the Claude apps gateway moves a request through the `upstreams` list, the ordered inference destinations in `gateway.yaml`. A down upstream isn't set aside during an outage. Each request that reaches it in the order still tries it, waits for the attempt to fail, and only then continues to the next upstream.